`Sendappnotifications` and `getCustomFieldValues` are two operations under the App tag of the Zoom Marketplace API, as listed by the Zoom plugin in Anthropic's knowledge-work-plugins repository. `Sendappnotifications` is a POST that sends app notifications, and its path does not begin with `/marketplace`. `getCustomFieldValues` is a GET that returns a user's custom field values.

```
POST /app/notifications
GET  /marketplace/app/custom_fields
```